**Q: Claude Code automatically lists my gateway's models in `/model`, or at least it used to. After I updated, they vanished. Is that a bug?**

That was a deliberate change. Discovery of models from a gateway's `/v1/models` endpoint was automatic only in Claude Code 2.1.126 through 2.1.128, where it applied when `ANTHROPIC_BASE_URL` pointed at an Anthropic-compatible gateway. Version 2.1.129 (May 6, 2026) made it opt-in. To have the `/model` picker list your gateway's models again, set this environment variable:

```bash
export CLAUDE_CODE_ENABLE_GATEWAY_MODEL_DISCOVERY=1
```

Start `claude` from that shell and open `/model`.